Rankings, trends over time and program-by-program learning results each get their own visual treatment in a sample health nonprofit presentation built by Claude. A horizontal bar chart ranks programs by satisfaction. A line chart tracks participation from quarter to quarter. A clustered column chart shows each program's knowledge gains. An overview, a showcase of top performers and a key insights and recommendations slide complete the set. This is the .pptx file from Claude Academy's use case on visualizing program data.